**Keeping the user's real product in a UGC ad**

A UGC (user-generated content style) product ad fails when the rendered shoe doesn't look like the user's shoe. The QuickDesign skill, writing about nano-banana-2 and Seedance 2.0 R2V (reference-to-video), says this happens when a photo is replaced by words such as "beige sneaker with suede toe and ripstop body": the model paints a generic sneaker and fills in the stitching pattern, sole color, lace weave and brand silhouette itself. Its remedy is to attach the photo, tell the model to match it exactly, replicate its textures and invent nothing, and refer to it as `@Image2`.